A physical-therapy clinic chain is adding a tool that summarizes patients' treatment records with Claude. Its developer reasons that the workspace where the company owns the storage must be the safest destination, and that the agreement already signed with Anthropic covers it.

Both assumptions are wrong for Enterprise Frontier Safeguards (EFS), the Claude Platform beta that writes Sealed Safety Data to customer-owned storage. EFS is not a HIPAA-eligible service, and it is not covered under an organization's Business Associate Agreement (BAA) with Anthropic. Protected health information (PHI) must not be sent to a workspace that uses EFS. Because EFS applies to every request in a Claude Platform workspace where it is enabled, the summarizer can't be exempted inside that workspace. The developer should keep it off the EFS workspace's API key and use Anthropic's EFS setup-planning guidance to decide where PHI workloads run.